A graduate student has a long report and wants its words in a plain text file. Her first attempt lost the arrangement of the pages, and she only needs the opening five anyway. The pdf skill in Anthropic's anthropics/skills repository on GitHub, a set of PDF instructions that Claude loads, shows the command-line tool `pdftotext` from poppler-utils for this job.

```bash
# Extract text
pdftotext input.pdf output.txt

# Extract text preserving layout
pdftotext -layout input.pdf output.txt

# Extract specific pages
pdftotext -f 1 -l 5 input.pdf output.txt  # Pages 1-5
```

The first command writes the text of `input.pdf` into `output.txt`. Adding `-layout` preserves the layout, which addresses her first complaint. The options `-f 1 -l 5` limit extraction to pages 1-5, which addresses the second.